**Where the external key validate step does not apply**

Customer-managed encryption key (CMEK) setup through the Claude Admin API normally includes a validation call between registering the key and attaching it to a workspace. In the Python SDK that call is `client.beta.organization.external_keys.validate(key.id)`, where `key` is the registered external key. One platform has no such step: Claude Platform on AWS. A CMEK script moved there drops the validation and also needs changes to its client, because that platform uses a different client.